Answers from a math-tutoring bot vary between runs, so its developer runs each test problem three times. She had begun a script to collapse the repeats into one pass or fail, which hid how often a problem was only sometimes solved.

The hillclimb eval report summarizes repeats, called reps, in each cell. When `reps > 1`, a binary (pass or fail) metric shows the rep-level pass rate, such as `67% (2/3)`. Float metrics show `mean ± sd`, the mean and standard deviation.

She can drop the script and record every run. In the hillclimb state schema (v2), an example's `results` maps each variant id to a list of `RepResult` entries:

```json
"results": {"baseline": [
  {"rep": 0, "scores": {"correct": 1, "clarity": 0.8}},
  {"rep": 1, "scores": {"correct": 0, "clarity": 0.6}},
  {"rep": 2, "scores": {"correct": 1, "clarity": 0.7}}
]}
```

With `correct` binary and `clarity` a float, the first cell reads `67% (2/3)` and the second shows `mean ± sd`.